**Joel Hron of Thomson Reuters on Claude Fable 5**

Joel Hron is the CTO at Thomson Reuters, and he has spent years putting AI inside products trusted by lawyers and accountants. He considers Claude Fable 5 a critical evolution in what is possible with AI for knowledge work. His reasons are the subject of the piece "Working at the frontier: How Thomson Reuters builds AI for high-stakes professional work," listed on the Claude Resources page.